**How money can leave on a fake approval**

Money can go out without a real approval when three things line up in a Claude API agent: a refund's approval is still pending, another tool returns a customer's email written to resemble that approval, and nothing besides Claude verifies it. If Claude treats the email as real, the payment happens. The setting that makes this kind of prompt injection more likely is async tools, where a result can be separated from its call by a long stretch of conversation, so forged text has a better chance of looking like the awaited result.